Knowing that code edits its request history does not yet show what the edit costs in Claude `thinking` blocks. For that, captured sessions are replayed against the Messages API with `"drop_block"`, as billed requests that you approve first, and the result identifies each affected conversation along with the turn and the cause. A `thinking` block is valid only while the `system` prompt, `tools`, and earlier messages are unchanged. The replay is the Measure step of `/claude-api preserved-thinking-migration`, part of the `claude-api` skill in Claude Code.